Dana has to put one number on a capacity request. Her company has 200 developers moving to Claude Code through its Claude Console (API) organization, and next month she plans a live workshop where a large group will be typing prompts at the same moment.

The number she needs is the organization's total tokens per minute (TPM). It comes from multiplying the recommended TPM per user by the number of users. An organization of 100-500 users is recommended 15k-20k TPM each, so Dana might request 20k per user:

```text
200 * 20,000 = 4 million total TPM
```

The workshop deserves separate thought. The per-user figures shrink with team size because fewer people tend to use Claude Code concurrently in larger organizations. Scenarios with unusually high concurrent usage, such as live training sessions with large groups, may need higher TPM allocations per user.